For a developer who needed help with a bug right away, Anthropic's advice on October 28, 2025 was to open the Claude.ai web interface and either paste the error message or describe the bug. The article giving that advice, "Fix software bugs faster with Claude," promised instant analysis. The model providing it was Claude Sonnet 4.5, which Anthropic described at that date as its most intelligent model yet.